Can a coding product raise performance and token efficiency at the same time? On Claude Opus 4.8, which tends to use more tokens in interactive settings, three changes serve both goals. Require fewer human interactions from users. Build in autonomous features, for instance an auto mode. Then set the effort parameter, the control for intelligence versus token spend, to `high` or `xhigh`.